**Q: Is there a Claude plugin that helps me find legal skills other people have built, and does it check them before installing?**

Yes on both counts. Legal Builder Hub, a plugin in the Claude marketplace at claude.com/marketplace/plugins/legal-builder-hub, works with legal skills made by the community. It has three jobs: finding those skills, evaluating them, and installing them. Between discovery and installation sits a security review gate, which the listing describes as coming "before anything lands in your environment." A lawyer who spots a promising community skill through Legal Builder Hub therefore gets a security review step ahead of the install. The listing page offers an "Add to Claude" button for adding the plugin.